`.text_stream` is a lens, a filtered view, on the `MessageStream` that `client.messages.stream()` yields in the Anthropic Python SDK. It iterates over the text deltas only, meaning the new pieces of text. Looping over the stream object itself produces events instead, and each event's `type` attribute says which kind it is.

```python
# only the text deltas
async for text in stream.text_stream:
    print(text, end="", flush=True)

# or: events, told apart by type
async for event in stream:
    if event.type == "text":
        print(event.text, end="", flush=True)
```